**Recent Earnings Highlights in the S&P Global equity research tear sheet**

Recent Earnings Highlights is the part of the S&P Global equity research tear sheet that recaps the latest quarter. It states the quarter and date, for example "Q3 FY2025 — October 2025", and then gives 3-4 bullets written with an investment lens. The skill favors segment-level specifics over strategic themes. Bullets cover which business lines accelerated or decelerated, along with margin trajectory, meaning any commentary on cost structure or profitability trends.